**Building a per-run consumption report**

A dashboard that shows how much each dynamic workflow run consumed cannot get its numbers from the run's own events. In Claude Managed Agents (beta), the `workflow_run` event family carries no usage figures at all. The data lives one level down: a run does its work in threads, and each of those threads reports what it consumed. Read the `usage` of each thread in the run to fill in the report.